An analytics lead wants to chart how often people actually approve her support agent's actions. Some decisions come from a human clicking a button, while others come from rules in the app's own code, and she needs to tell them apart.

In the TypeScript Agent SDK, the `canUseTool` permission callback returns a `PermissionResult`, and both its allow and deny forms accept an optional `decisionClassification` field. That field chooses the `source` value that the `tool_decision` event reports for the result. It takes one of four values: `"user_temporary"`, `"user_permanent"`, `"user_reject"` or `"config"`.

For decisions the app makes without prompting the user, the value to set is `"config"`:

```typescript
return {
  behavior: "allow",
  updatedInput: input,
  decisionClassification: "config"
};
```

The `"config"` value requires Agent SDK v0.3.336 or later, so she checks the installed version before relying on it.